A developer's invoice-processing agent, built on `claude-opus-5-6` with the Claude Messages API, has a helper that stamps `is_error: false` or `is_error: true` on every tool reply. She now wants slow OCR jobs to report "still working" and finish later.

Async tools cover this: a `tool_result` block carries a `status` of `running`, `completed` or `failed`. Her helper has to change first, because one block can't have both `status` and `is_error`, whatever their values. Even `is_error: false` counts. Whenever she sets `status`, she drops `is_error`.

A `failed` status means the same as `is_error: true` and follows the same content rule: `content` must be text and can't be empty.

```json
{
  "type": "tool_result",
  "tool_use_id": "toolu_01",
  "status": "failed",
  "content": "OCR job ocr-311 failed: page 4 is unreadable."
}
```

Async tools need no beta header of their own.